During a code review, an engineering lead notices that a teammate's desktop app asks to enter a Zoom call as soon as the window opens, without checking whether the SDK, the software development kit it is built on, has finished authenticating. He wonders whether to flag it.

According to the Join Meeting Pattern for the Electron Meeting SDK, part of the partner-built Zoom plugin in Anthropic's knowledge-work-plugins repository, he should. Step two of that pattern reads "Ensure SDK auth completed," and only step three calls the join/start meeting API via the meeting service. Authentication is therefore a precondition of the call. His review comment can ask the teammate to confirm that SDK authentication is complete and to make the join or start call through the meeting service only afterward.